The backend of a trip-planning app stores a list of helper agent IDs for flights, hotels and activities. Each time a traveler starts a plan, the developer expects to pass that list along, and he cannot find the argument for it.

No such argument is needed. In Claude Managed Agents (beta), the roster, which is the list of agents a coordinator may delegate to, lives in the `multiagent` field of the coordinator agent's own config. The platform resolves it from there, so `sessions.create()` only references the coordinator's ID. With the Python SDK, where `planner` is the coordinator and `env` the environment:

```python
session = client.beta.sessions.create(
    agent=planner.id, environment_id=env.id, async_tools={"type": "enabled"},
    budget={"type": "limit", "max_list_cost": {"amount": "2500", "currency": "USD"}},
)
```

The helper IDs belong in `subagents.predefined_agents` when the planner is created or updated. The budget, 2500 cents or $25, is there because a session with dynamic workflows on should have one.